`contact_center_skill:read:admin` and `contact_center_skill:write:admin` are Zoom's classic OAuth scopes for Zoom Contact Center skills. The first covers Get a skill, List skills, Get a skill category, List skill categories and List user's skills. The second covers creating, updating and deleting skills, doing the same for skill categories, and two user operations: Assign user's skills and Unassign user's skill. The Zoom plugin in anthropics/knowledge-work-plugins lists both in its OAuth reference file, `classic-scopes.md`.